**Q: HubSpot Starter. Does the social-content-engine example stage posts there?**

No. In the Okonkwo Mechanical worked example for the social-content-engine skill, part of Anthropic's small-business plugin, the sample HVAC company has HubSpot on the Starter tier, and the example states that social staging is not available there. The skill uses the CSV path instead.

On that path, Claude hands the owner a file named `content-calendar-july.csv` that carries the same dates, captions and images and can be imported into Buffer or Later. Claude also warns the owner that nothing publishes until he imports the file and hits schedule.